The working folder for a headcount reconciliation in Claude Cowork is a single folder that Claude both reads from and writes to. Set it up by dragging in the files the task uses, namely the Workday export, the headcount plan, and the payroll register, and then granting Claude access to that folder in the Claude desktop app. The finished reconciliation is written back to the same place.